**Q: Bumping `@anthropic-ai/bedrock-sdk` from 0.36.0 to 1.0.0. Anything breaking?**

Yes, one item was flagged. Version 1.0.0 of Anthropic's TypeScript Bedrock SDK, released on 2026-10-21, added support for the new API version 2026-10-21, and the release notes list that addition under breaking changes as well as under features. The API version carries the same date as the SDK release, which makes the two easy to pair in memory: SDK 1.0.0 brought API version 2026-10-21. Treat the move from 0.36.0 (2026-10-20) to 1.0.0 as a breaking upgrade even though the two releases were only a day apart.